An eval, short for evaluation, typically has four parts according to the Claude Cookbook recipe "Building evals" (March 3, 2024). First comes the input prompt that is fed to the model. The output is what results from running that prompt through the model under evaluation. A "golden answer" serves as the reference that the output is compared against. Last is the score, generated by a grading method, which represents how the model did on the question.